**Trailing whitespace in a `char_location` citation**

A `char_location` citation, the type that the Claude API returns for plain text documents, can have `cited_text` that ends in whitespace. With the document "The grass is green. The sky is blue.", the space between the sentences belongs to the first one:

```json
{
  "type": "char_location",
  "cited_text": "The grass is green. ",
  "document_index": 0,
  "document_title": "Example Document",
  "start_char_index": 0,
  "end_char_index": 20
}
```

The next sentence, "The sky is blue.", picks up at `start_char_index` 20 and has `end_char_index` 36.